Structured outputs and strict tool use both rely on a schema, and Claude Sonnet 5.6 changes two things for both features in the Claude API. First, most keywords that aren't part of JSON Schema, `nullable` among them, now cause a 400 error, even where Claude Sonnet 5.5 accepts them. They have to be removed or replaced. Second, a response that fails to match the schema, which is rare, can finish with the stop reason `schema_enforcement_failed`. Claude Sonnet 5.5 doesn't return that value, and Amazon Bedrock reports the mismatch as an error instead.